**`--setting-sources` in the Claude Code CLI**

`--setting-sources` decides which sources of settings Claude Code loads. Its value is a comma-separated list drawn from three names: `user`, `project`, and `local`. The following command names two of the three:

```bash
claude --setting-sources user,project
```

Despite the similar name, it is not the same flag as `--settings`, which passes setting values through a JSON file or an inline JSON string.